**`FORCE_AUTOUPDATE_PLUGINS` in sessions that make no updates**

`FORCE_AUTOUPDATE_PLUGINS` turns on plugin updates even in the Code sessions where Claude Code normally makes none. In Claude Desktop on third-party (3P), those Code sessions are:

* All Code sessions when `inferenceGatewayAuthScheme` is `x-api-key`
* Code sessions on an SSH host or in WSL before version 20.3155.0 (before 19.39161.0 with the Enterprise Admin Console)
* Code sessions that the organization's launcher starts, when the launcher passes on the environment variables that it receives

Claude Code also makes no automatic plugin updates in tasks or in Chat conversations.